The Amadeus Travel Builder plugin for Claude is, according to its marketplace listing, a way to build applications that include travel-related capabilities on live Amadeus data using the Amadeus Travel Builder APIs. The listing names flight search, tour and activity recommendations, real-time pricing and booking links, and airport and city lookup, along with other travel capabilities. It says these can be exposed "with no API docs to read first."